.docx and .xlsx are examples of file types that the Claude API `document` block doesn't support. The `document` block is the content block that carries a file's content for features such as citations. For these formats, convert the file to plain text and include that content directly in the message content. Formats such as .csv and .md are a different case: they are plain text already, so they can also be uploaded with an explicit `text/plain` content type.